A static-site builder for local bands lets Claude update tour dates by changing files directly, and it offers a "revert last change" action. The Python code dates from Claude Opus 4.1, and the maintainer is preparing it for Claude Opus 5.6.

File changes go through the text editor tool, and Claude Opus 5.6 accepts just one version of it: `text_editor_20250728`. Both the type and the name in the declaration change:

```python
# Before
tools = [{"type": "text_editor_20250124", "name": "str_replace_editor"}]

# After
tools = [{"type": "text_editor_20250728", "name": "str_replace_based_edit_tool"}]
```

Updating the type alone leaves the job half done, because the new version is declared with the name `str_replace_based_edit_tool`. The revert action needs attention as well. It was built on the `undo_edit` command, and any code that uses `undo_edit` should be removed when moving from Claude Opus 4.1 to Claude Opus 5.6.